**Q: Someone told me that in Anthropic's Claude Code, Level 2 workshop the tests get written before the implementation. Is that right?**

Yes. The step is called "Tests first, then hand it off." You have Claude Code write failing tests from the spec, which is the project description it produced earlier by interviewing you about your goal. Claude Code then builds until those tests pass. The handoff involves fewer stops for approval along the way. Note that Claude Code writes the tests as well as the implementation, so you are directing both rather than writing the tests by hand.